**Q: Admin here. We'd rather not enable Chat and Cowork unified. Does that rule out Claude Science?**

It doesn't. An organization that wants to keep **Chat and Cowork unified** off can set up Claude Science for Cowork instead, which has fewer features.

That setup replaces the first two steps of the standard admin path: turning on **Chat and Cowork unified** in **Organization settings > Capabilities**, and selecting **Set up** in **Organization settings > Claude Science**. The choice matters because turning on Chat and Cowork unified gives it to everyone with a User, Admin, or Owner role, even if they don't use Claude Science. On Enterprise, you can instead turn it on and leave members out by first moving them to custom roles that don't include it.